Programmatic tool calling is a Claude Platform feature that lets code running inside the code execution container call the developer's own tools. The container is the server-side sandbox of the code execution tool. The feature was added by tool version `code_execution_20260120`, and `code_execution_20260521` builds on that version. It isn't available on Claude Haiku 4.5, where the newer versions behave like `code_execution_20250825`.